**Q: Which Anthropic headers go on a list-threads call for Managed Agents on Bedrock? Are they mandatory?**

Two are defined for List Session Threads in the beta Managed Agents API on Amazon Bedrock, and both are marked optional. `anthropic-version` takes a string, and `anthropic-beta` takes an array of AnthropicBeta values. The documented curl example for `GET /anthropic/v1/sessions/{session_id}/threads` sends both of them:

```bash
-H 'anthropic-version: 2026-10-21' \
-H 'anthropic-beta: managed-agents-2026-04-01' \
```

Watch the dates, because they differ: the version value is `2026-10-21`, while the beta value is `managed-agents-2026-04-01`. Authentication in that example is handled separately from these two headers, through AWS SigV4 request signing and an `x-amz-security-token` header.